**`%LOCALAPPDATA%\Claude-3p`**

`%LOCALAPPDATA%\Claude-3p` became the location for the data of a new Claude profile in third-party (3P) deployments with Claude Desktop v7.37095.0 (2026-11-24). The folder is outside the app package. The change covered Windows 10 (21H2 and later) and Windows Server 2022, except in the Microsoft Store version. Existing Claude profiles stayed where they were.